**External Contacts (Zoom Phone API)**

External Contacts is a Zoom Phone API tag with five operations, according to the endpoint inventory in the partner-built Zoom plugin for Claude. The collection path lists and adds contacts, and the path ending in `externalContactId` gets, updates or deletes one contact. The get and delete operation IDs are written with "A" before "External".

```
GET    /phone/external_contacts                      listExternalContacts
POST   /phone/external_contacts                      addExternalContact
GET    /phone/external_contacts/{externalContactId}  getAExternalContact
PATCH  /phone/external_contacts/{externalContactId}  updateExternalContact
DELETE /phone/external_contacts/{externalContactId}  deleteAExternalContact
```